**Q: I assumed deleting a vault in the Claude API gives back an empty response, like many REST deletes do. Is there anything to parse?**

There is a body. The beta Delete a Vault endpoint (`DELETE /v1/vaults/{vault_id}`) returns a `BetaManagedAgentsDeletedVault` object, which confirms that the vault was deleted. It has three fields:

- `type`, with the value `"vault_deleted"`
- `vault_id`, the unique ID of the deleted vault (`vlt_...`)
- `id`, which is deprecated and always equals `vault_id`

Parse it as JSON and take the identifier from `vault_id` rather than from the deprecated `id`.